**Seeing calls made to my key**

*Can I see when my KMS key gets called on Claude Platform on AWS? Where's the log?*

CloudTrail is where those calls appear. After a customer-managed encryption key (CMEK) attached to a Claude Platform on AWS workspace takes effect, CloudTrail records the calls to that AWS KMS key. The condition is the key taking effect; the Claude Console message **Workspace settings updated.** is what you see on confirming the attachment. The key policy grants access to the AWS service principal `aws-external-anthropic.amazonaws.com`, and the key sits in the AWS account that hosts your organization.